**The `mcp-name:` string for Cargo packages**

`mcp-name: $SERVER_NAME` is the string that the MCP Registry (in preview) looks for to verify ownership of a Cargo (Rust) package. It belongs in the package README, which is rendered to HTML and served by the static CDN of crates.io. The `$SERVER_NAME` part must match the server name in `server.json`. The token has to be visible text, since crates.io drops HTML comments. For a server named `io.github.username/widget-mcp`:

```markdown
# Widget MCP Server

A Rust-native MCP server for widget operations.

- MCP Registry name: `mcp-name: io.github.username/widget-mcp`
```